**Several tool calls in one Claude API response**

In traditional tool calling on the Claude API, the model asks for a tool, the application runs it, and the result travels back to the model in a new request. A response is a list of content blocks. A text block carries prose, and a `tool_use` block names a tool and gives its input. One response can hold several `tool_use` blocks.

The Claude Cookbook tutorial on Programmatic Tool Calling (PTC), published November 24, 2025, shows this in its baseline run, which used `claude-sonnet-4-6` without PTC through the Anthropic Python SDK with the beta `advanced-tool-use-2025-11-20`. The agent was asked which engineering team members had exceeded their Q3 travel budget, using a mock expense API.

Its first response called `get_team_members` with `{"department": "engineering"}`. With the team list in hand, `claude-sonnet-4-6` used its second response to ask for the Q3 expenses of all eight engineers together. That response had 9 content blocks. Block 1 was text, and blocks 2 through 9 were `get_expenses` calls.

The opening text read "Now let me get the Q3 expenses for all engineering team members:". This prose was an introduction to the calls and not a final answer, and the stop reason showed it. The stop reason, the field that says why a response ended, was `tool_use`. A response that requests tools ends with `tool_use` even if text accompanies the requests.

The tutorial's visualization helper prints a caller line for each tool call. All eight calls were marked "Caller: model (direct)", which means that the model issued them itself. PTC works differently: Claude writes code that calls tools inside the code execution environment, without a round trip through the model for each invocation.